A hotel group wants its housekeeping-roster agent to edit spreadsheets in `/workspace` on an in-house machine. The Python developer searched for a single "run one job" method on the worker and found nothing.

Claude Managed Agents self-hosted workers have no `run_one()`. Claiming and servicing are separate steps: `client.beta.environments.work.poller(...)` is iterated with `async for` to claim items from the environment's work queue, and `handle_item` on a worker services each claimed item.

```python
async for work in client.beta.environments.work.poller(
    environment_id=environment_id,
    environment_key=environment_key,
    block_ms=None,
    reclaim_older_than_ms=2000,
    drain=True,
    auto_stop=False,
):
    await client.beta.environments.work.worker(workdir="/workspace").handle_item(
        work_id=work.id,
        environment_id=environment_id,
        session_id=work.data.id,
        environment_key=environment_key,
        work_secret=work.secret,
    )
```

The `workdir` argument names the directory in which the tools operate, and `client` is an `anthropic.AsyncAnthropic` authenticated with the environment key. After a `session.status_run_started` webhook, this loop runs as a background task and is never awaited inside the HTTP handler.